**Q: I have a stack of contracts and want the same data points pulled from each into a spreadsheet I can check. Can Anthropic's Corporate Counsel Plugin do that?**

Yes, with the tabular review command in the M&A module of the Corporate Counsel Plugin (`corporate-legal`, part of claude-for-legal):

```
/corporate-legal:tabular-review
```

It reviews a document set against a typed column schema, which defines the data points to collect. The result has one row per document and one column per data point, and every cell is cited to source so that you can check it. Output comes as `.xlsx`, `.csv` or markdown. The review also feeds the plugin's material-contract-schedule skill, which builds the material contracts disclosure schedule.